`computer_20251124` is an earlier computer tool type whose support on Claude Sonnet 5.5 depends on the platform. On the Claude API and Google Cloud it returns 400 `'claude-sonnet-5-5' does not support tool types: computer_20251124.`, and the type to declare is `computer_toolset_20260801`. Amazon Bedrock still accepts `computer_20251124` for Claude Sonnet 5.5.

For the Claude API:

```json
{
  "model": "claude-sonnet-5-5",
  "tools": [{"type": "computer_toolset_20260801"}]
}
```